A major version upgrade of the `Anthropic` NuGet package is how an application built on the Anthropic C# SDK moves to a new Claude API version. The SDK sends requests with the API version that was current when its major version was released, so the two advance together. For instance, a project on a release earlier than 13.0.0 doesn't use API version `2026-10-21`, because 13.0.0 is the first to use it.